**Keeping your controls standards for future runs**

After a few minutes of explaining your control-ID scheme and your risk and control matrix columns to Claude Cowork, you can keep those rules so later documentation follows them. The way to do so is to save the task as a skill of your own, using a request like this one:

```
Make what we've done in this task so far into a skill called /controls-package.
```

Two steps remain afterward: look over the new `/controls-package` skill, and check whether Claude saved it, saving it yourself if not.